`"default"`, `"acceptEdits"` and `"plan"` are three of the six values of `PermissionMode`, the Python Agent SDK type that controls tool execution. `"default"` gives standard permission behavior. `"acceptEdits"` accepts file edits automatically. `"plan"` is planning mode, in which Claude explores and plans.

```python
"default",  # Standard permission behavior
"acceptEdits",  # Auto-accept file edits
"plan",  # Planning mode - Claude explores and plans
```

The remaining values of the type are `"dontAsk"`, `"bypassPermissions"` and `"auto"`.